**Troubleshooting: a Claude API key may be compromised**

**Symptom A: an email from Anthropic says your key was exposed on GitHub.**

*Cause.* GitHub scans public repositories for Claude API keys as part of its Secret scanning partner program, in which Anthropic participates. When GitHub finds one, it notifies Anthropic immediately. Anthropic automatically deactivates the key to prevent abuse and emails the affected user with details.

*Fix.* Do not turn the key back on. Delete it, create a new key, and update any apps that used the old one.

**Symptom B: you see activity that you don't recognize.**

*Where to look.* The Logs page (platform.claude.com/logs) and the Usage page (platform.claude.com/usage) in the Claude Console are the places to review activity for your API keys. Anthropic recommends checking them regularly, not only after a problem appears.

*Fix.* Suspicion is enough reason to revoke a key immediately:

1. Log in to your Claude Console account.
2. Open the API keys page (platform.claude.com/settings/keys).
3. Click the menu, shown as three horizontal dots, next to the key in question.
4. Select "Delete API key."

**Reducing the impact next time.** How much you must shut off depends on how the key was used. Where possible, give development, testing and production their own keys. Usage can then be correlated with a particular internal use case, and a compromised testing key, for example, can be disabled quickly without touching the key that production uses.